A receiver can return 403 even though its grant lists the calling system. This happens when the call passes through a forwarding proxy for authentication: the identity that shows up belongs to the proxy, which was never granted access. The receiver's log, not the caller's configuration, settles which identity is in play. Anthropic's On-Call Kit states this in its deploy-rollout triage reference as the rule to ask "what principal actually arrives?" in place of "what did I configure?"